**We run Claude Code through Bedrock, so I figured session recap isn't on for us. True?**

That stopped being true in Claude Code 2.1.110. Session recap is the feature that provides context when you return to a session. Version 2.1.110 enabled it for users with telemetry disabled, a group covering Bedrock, Vertex, Foundry and anyone using `DISABLE_TELEMETRY`.

If you don't want it, opt out through `/config` or by setting an environment variable:

```bash
CLAUDE_CODE_ENABLE_AWAY_SUMMARY=0
```